After a year of contributions, developer productivity lead Fatima suspects that half the guides her engineers wrote for Claude are never used. Asking around in chat has produced only guesses.

Claude Code can report usage of these guides, which it calls skills, through OpenTelemetry. Fatima enables the OpenTelemetry logs exporter and sets `OTEL_LOG_TOOL_DETAILS=1`, which makes skill names appear verbatim instead of redacted. Without that setting she could not tell one skill from another.

She then looks at the `skill_activated` event, which records every invocation. Its `skill.name` attribute holds the skill that ran, and `invocation_trigger` records whether a command, Claude, or a nested skill invoked it. Comparing those names with the skills in the repository shows which ones never appear and which run only through another skill, so she knows what to consolidate or retire.